A search query can contain whatever the agent writes into it, and a domain allowlist only decides where the results come from. On Claude Managed Agents (beta), an agent holding data that should stay out of queries therefore needs each search held for approval, meaning `always_ask` on `web_search`; without such data, `always_allow` is the recommendation. Fetching has its own risk, because the requested URL can deliver data to the destination site. For that reason the permission policy recommended for `web_fetch` is `auto`.